The number of request headers declared when an MCP server was added to an organization shows up in the Claude Compliance API activity feed under one condition: the request must have declared either an auth method or no auth. Without that declaration, the count is left out of the activity. Code that reads GET `/v1/compliance/activities` finds the number in the optional `header_count` field of the `mcp_server_created` activity.